**Who does what: agent, user and action in the email-agent demo**

Anthropic's email-agent demo, a local-development-only app in the `anthropics/claude-agent-sdk-demos` repository, supports one-click email actions. Its action-creator skill describes triggering in five steps, which can be compared by who is responsible for each. The right-hand column follows the skill's invented ACME invoice example.

| Party | Role in the five-step flow | In the ACME example |
|---|---|---|
| Agent | Discovers the template (a reusable operation) by reading available actions during conversation, then creates an instance with specific parameters | Searches emails first, finds Invoice #2024-001 is 15 days overdue, and builds the instance |
| User | Sees the instance as a clickable button in chat, then clicks it | Sees and clicks "Send payment reminder to ACME Corp for Invoice #2024-001" |
| Action | Executes, after which a success or failure message appears in chat | Sends the email and returns "Payment reminder sent to ACME Corp" |

The instance is what passes from the agent's work to the user's button. The skill shows it as an object in which `params` holds the parameter values and `templateId` identifies the template they apply to:

```
{
  templateId: "send_payment_reminder_acme",
  params: { invoiceNumber: "INV-2024-001", amount: "$5,000", daysPastDue: 15 }
}
```

The invoice number, amount and days overdue are illustrative values.

Developers who need more than this outline are directed to `ACTIONS_SPEC.md` in the project root, which the skill calls the full specification. It is the place to look for the WebSocket protocol and frontend integration, for the ActionsManager implementation and the complete type definitions, and for advanced examples, logging and the audit trail.